While helping his father get comfortable with the Claude app, Tomás gets a phone call: his father has a chat open about repairing a garden fence and has searched all around the message box for a way to change its title or throw it away. He cannot find a button for either.

The control he is missing is the conversation's own name. In the Claude app, the name shown at the top of the screen is clickable, and clicking it brings up two options for that conversation: "Delete" and "Rename". Tomás tells his father to keep the fence chat open, click its name at the top, and choose "Rename" if he wants a better title or "Delete" if he is finished with it. Both actions start from that same click.